When a Claude Code session's `total_tokens` goes past `raw_max_tokens`, the `/context` data in the TypeScript Agent SDK gains an extra object that is absent otherwise. It gives the excess as `tokens_over` and labels the window with a `kind` of `"hard_limit"` or `"compaction_window"`. Treat that label as a note on how Claude Code resolved the window, not as a prediction of whether the API will accept the next request. The object is the `over_limit` field of `SDKContextUsage`, a type exported by Agent SDK v0.3.232 and later.

```typescript
// usage is an SDKContextUsage
if (usage.over_limit) {
  console.log(usage.over_limit.tokens_over, usage.over_limit.kind);
}
```